An LLM gateway may expose a Claude model under its own alias, and Claude Code can emit a diagnostic line for such an ID. The fix is to map an Anthropic model ID to the alias in a settings file, with the alias on the value side of a `modelOverrides` entry, never as the key. Below, `team-sonnet` stands in for the alias. With the entry in place, the `[claude-code:unrecognized_model]` line stops for that ID.

```json
{
  "modelOverrides": {
    "claude-sonnet-4-6": "team-sonnet"
  }
}
```